**Q: How does my web app find out that the Zoom host switched captions off or froze the language?**

Listen for the three caption events in the Zoom Video SDK for Web that pass a boolean. `caption-enable` reports captions being enabled or disabled, `caption-language-lock` reports the host locking or unlocking the transcription language, and `caption-host-disable` reports that the host disabled captions. The transcription guide in the partner-built Zoom plugin for Claude uses them to show or hide the caption UI and to disable or enable the language selector, through helper functions your app provides:

```javascript
client.on('caption-enable', (isEnabled) => {
  if (isEnabled) { showCaptionUI(); } else { hideCaptionUI(); }
});
client.on('caption-language-lock', (isLocked) => {
  if (isLocked) { disableLanguageSelector(); } else { enableLanguageSelector(); }
});
client.on('caption-host-disable', (isDisabled) => {
  if (isDisabled) { hideCaptionUI(); }
});
```